**Getting an enrollment URL for a user profile in Go**

When a Go program needs an enrollment URL for one of its user profiles, the request to Anthropic's API is a POST to /v1/user_profiles/{user_profile_id}/enrollment_url, and the typed result is `*anthropic.BetaUserProfileEnrollmentURL`. The Anthropic Go SDK offers it as a beta method directly on the user profiles service, named `NewEnrollmentURL`, so the full call is `client.Beta.UserProfiles.NewEnrollmentURL`.

```go
// body: anthropic.BetaUserProfileNewEnrollmentURLParams
enrollment, err := client.Beta.UserProfiles.NewEnrollmentURL(ctx, userProfileID, body)
if err != nil {
	return err
}
```